A bookkeeper trying to win her first restaurant clients is stuck on follow-ups. After the first email, what should the next ones say?

The outreach-composer skill in Anthropic's Small Business plugin includes a worked example in its output template, using made-up people and companies. It shows four messages over 21 days, each with its own angle:

1. The opener is grounded in a specific trigger, a permit filed for the Kellogg Street building.
2. On day +4, a follow-up gives a customer result: "Corwin & Bay went from 9 contracts to 1, saved 14%".
3. On day +11, a heads-up about a new commercial refrigerant rule is marked "useful either way".
4. On day +21, "Last one from me" is a clean close-out with the door left open.

The example concerns service plans for property managers, but it shows the bookkeeper an order: trigger, result, useful news, close-out.